`updated_at`, a read-only String on each item of the Anthropic Terraform provider's `anthropic_beta_claude_tag_slack_channels` data source, is the time Claude Tag's record of the Slack channel last changed. It moves on every change to a setting. It can also move when something changes that no response holds. A later value therefore says to read the channel again, not that a setting changed. Attaching a Bundle to the channel or detaching one does not by itself move `updated_at`.